Reasoning can go missing from a Claude API conversation even when `system` and every message were replayed untouched. One place to look is the tool definitions. On models with preserved thinking, such as Opus 5.5+ or Claude Haiku 5.5, thinking blocks are checked against the tools that were sent, so a description that embeds today's date, a build version, a renewed token or a current listing differs between requests. That difference is a re-render, and later reasoning is dropped (`drop_block`) or the request fails (`error`). The remedy is to freeze both description and schema text for the conversation's whole life.